# How to scope a cleanup job for files, agents and sessions on Claude Platform on AWS

A scheduled job that clears out test leftovers needs removal rights and little else. On Claude Platform on AWS, those rights are AWS IAM actions in the `aws-external-anthropic` namespace, and removal works differently for each resource.

**Step 1: files.** Grant `ListFiles` for `GET /v1/files` and `DeleteFile` for `DELETE /v1/files/{id}`. Leave out `CreateFile` (`POST /v1/files`). Add `GetFile` only when the job must read `GET /v1/files/{id}`, knowing that the same action unlocks the bytes at `GET /v1/files/{id}/content`.

**Step 2: agents.** Hard deletion is unavailable for agents, so the job archives them. Grant `ArchiveAgent`, which authorizes `POST /v1/agents/{id}/archive`. The job has no use for `CreateAgent` (`POST /v1/agents`) or `UpdateAgent` (`POST /v1/agents/{id}`).

**Step 3: sessions.** Here there is a choice between two operations. `ArchiveSession` authorizes `POST /v1/sessions/{id}/archive`, and `DeleteSession` authorizes `DELETE /v1/sessions/{id}`. Grant whichever the job performs.

**Step 4: plan the off switch.** Denying `aws-external-anthropic:Delete*` halts file and session deletion, but the job could go on archiving agents and sessions. To pause it, name the archive actions in the deny as well. A complete block on agent writes lists `CreateAgent`, `UpdateAgent` and `ArchiveAgent`. A complete block on writes under `/v1/sessions` lists `CreateSession` (`POST /v1/sessions`), `UpdateSession`, `ArchiveSession` and `DeleteSession`. Even with those four denied, a session in a self-hosted environment can be stopped by any principal that has `ProcessEnvironmentWork`, the action for self-hosted environment workers.